Three key providers can back an external key config in the Claude API: AWS KMS, Google Cloud KMS and Azure Key Vault. A request names its provider with the `type` value `"aws"`, `"gcp"` or `"azure"` respectively, next to the coordinates that identify the key and authenticate to it. All of this provider identity and auth information sits in one object, the `provider_config` parameter of `POST /v1/organizations/external_keys`.

```json
"provider_config": { "type": "gcp", "key_name": "<full resource name of the Cloud KMS key>" }
```